# Code review: porting a Managed Agents deployment script to Claude Platform on AWS

The pull request moves a Create Deployment call (Managed Agents beta) from the direct Claude API to Claude Platform on AWS. This is the submitted draft, where `$BODY` holds the JSON request body:

```bash
curl https://aws-external-anthropic.$AWS_REGION.api.aws/v1/deployments \
    -H 'Content-Type: application/json' \
    -H 'anthropic-version: 2026-10-21' \
    -H "Authorization: Bearer $ANTHROPIC_API_KEY" \
    -d "$BODY"
```

**URL: approved.** The host and path match the AWS endpoint.

**Authentication: change requested.** The AWS route signs requests with SigV4 rather than sending an Anthropic API key. Use `--aws-sigv4`, `--user` and the `x-amz-security-token` header.

**Workspace: change requested.** On AWS, the `anthropic-workspace-id` header identifies the workspace. The old script had none, as the direct API example names no workspace, and Google Cloud (Anthropic managed) puts that ID in the URL path.

**Beta header: restore it.** The line `anthropic-beta: managed-agents-2026-04-01` was lost in the port. It appears in the direct, AWS and Google Cloud examples alike.

**Body: no edits needed.** All three routes use the same JSON. As a quick check, confirm that `agent.id` starts with `agent_` and `environment_id` with `env_`. Deployments come back with `depl_` IDs, and vault IDs start with `vlt_`.

```bash
curl https://aws-external-anthropic.$AWS_REGION.api.aws/v1/deployments \
    -H 'Content-Type: application/json' \
    -H 'anthropic-version: 2026-10-21' \
    -H 'anthropic-beta: managed-agents-2026-04-01' \
    --aws-sigv4 "aws:amz:$AWS_REGION:aws-external-anthropic" \
    --user "$AWS_ACCESS_KEY_ID:$AWS_SECRET_ACCESS_KEY" \
    -H "x-amz-security-token: $AWS_SESSION_TOKEN" \
    -H "anthropic-workspace-id: $ANTHROPIC_AWS_WORKSPACE_ID" \
    -d "$BODY"
```